After a reorganization at a media company, Diego keeps a spreadsheet that maps IDs such as `tdst_...` to the teams that own each tracing backend, because the labels stored with them refer to departments that no longer exist.

He can fix the labels at their origin. Those IDs belong to telemetry destinations, the OpenTelemetry endpoints that receive an organization's spans in the Claude API. The beta Update a Telemetry Destination endpoint, `POST /v1/organizations/telemetry_destinations/{destination_id}`, has a `display_name` parameter that sets a new human-readable name of 1 to 255 characters. Other settings keep their stored values when the body contains only the name.

```json
{"display_name": "Newsroom platform traces"}
```

To leave a destination with no name, Diego sends `null`, which clears it:

```json
{"display_name": null}
```